An engineering manager at a small design agency has the twenty tips and tricks messages from Anthropic's Claude Code communications kit in front of her. Her developers already know the basics, and she wonders whether she must post all twenty in sequence. She does not. These ready-to-paste Slack and Teams posts about Claude Code features each stand alone, with no required order.

The kit offers two ways to use them. She can drip one or two a week into the `#claude-code` channel, or she can pick the five that match her team's gaps. If her team keeps pasting file contents and repeating project details, she might begin with the posts on `@` references and `/init`. Either way, she must replace every [bracketed placeholder], such as [file] or [module], before sending.